**Q: We send thinking blocks back to Claude on every request. I assumed that anything said while an async summary is being written gets folded into the summary, so its thinking doesn't matter. Right?**

No. With background compaction (beta, Messages API, header `compact-2026-09-04`), the summary replaces only the messages that the compaction request held. Turns that arrive while it is being written are kept turns: they stay in your history, after the compaction block. If you return thinking blocks on a model with preserved thinking, the thinking inside those turns remains valid only as long as the conditions for kept thinking hold. Timing matters too: send the swapped history on the first request after the block arrives, so thinking produced during the wait stays valid.